**Q: If a file appears in my session's listing, I can assume it's fetchable, correct? Using the C# SDK with Claude Managed Agents.**

Don't assume that. Each item returned by `client.Beta.Files.List` has a `Downloadable` property, and your loop should read it before calling `client.Files.Download`. Skip the file unless the value is `true`:

```csharp
var files = await client.Beta.Files.List(new() { ScopeID = session.ID, Betas = ["managed-agents-2026-04-01"] });
await foreach (var file in files.Paginate())
{
    if (file.Downloadable != true) continue;
    using var download = await client.Files.Download(file.ID);
    // save the stream to a path built from file.ID
}
```

The comparison `!= true` lets only files marked downloadable reach the download call. Managed Agents is a beta feature, and scoping the list to a session with `ScopeID` requires the `Betas` value shown.